**How altered or repeated Access Transparency events are caught**

Suppose an event in the window being rechecked now has other log entry bytes, has moved to another index in the transparency log (beta), or has lost its index since an earlier run recorded it. Or no signed checkpoint has covered it 24 hours after it was first seen. Or a single run, or a single `events FILE` input, holds the same activity `id` at two positions, or twice at one position with conflicting content. Anthropic's open-source `axt-verify` tool treats each case as a verification failure and returns exit status `1`.